A scheduled job or CI job that runs Claude Code under a developer's sign-in to an Enterprise Admin Console organization works only while that sign-in lasts. After the sign-in ends, the job can't start Claude Code. It receives the same message that a developer would see, along with exit code 1. On Claude Code 2.1.347 and later, the job's output shows the end date of the sign-in in advance.